**Turning notes or a conversation into a deck**

Someone with a set of notes, a report, or a finished conversation with Claude can turn that material into an on-brand deck and export it as a PowerPoint or PDF file. The tool for this job is Claude Slides. Admins of Team and Enterprise organizations who are looking for its control should open Organization settings > Artifacts, where a setting specific to Claude Slides lives.